**`ClaudeSDKClient`: changing configuration between turns in Python**

`ClaudeSDKClient` lets a Python Claude Agent SDK program change the model and permission mode between turns. Open it with `async with`, send a prompt with `client.query(...)`, and read `client.receive_response()`. Before the next prompt, await `set_model()` and `set_permission_mode()`. `AssistantMessage.model` names the model that answered. On the Claude API, this program reports `claude-sonnet-5` for the first turn and `claude-opus-5` for the second.

```python
import asyncio

from claude_agent_sdk import AssistantMessage, ClaudeAgentOptions, ClaudeSDKClient

async def main():
    options = ClaudeAgentOptions(model="claude-sonnet-5")

    async with ClaudeSDKClient(options=options) as client:
        await client.query("Reply with exactly: ready")
        first_model = ""
        async for message in client.receive_response():
            if isinstance(message, AssistantMessage):
                first_model = message.model

        await client.set_model("claude-opus-5")
        await client.set_permission_mode("acceptEdits")

        await client.query("Reply with exactly: done")
        second_model = ""
        async for message in client.receive_response():
            if isinstance(message, AssistantMessage):
                second_model = message.model

    print(f"First turn model: {first_model}")
    print(f"Second turn model: {second_model}")

asyncio.run(main())
```